**If a list response has `has_more`, is it always the `after_id` style?**

No. The presence of `has_more` doesn't identify the pagination scheme in the Claude API. It appears in the scheme used by Message Batches, Models and several Admin API endpoints, which take `after_id`/`before_id` and return `has_more`, `first_id` and `last_id`. However, some endpoints on the `page`/`next_page` scheme, which most Claude Managed Agents (beta) lists follow, also return a `has_more` boolean alongside `next_page`. For those endpoints, you still advance by passing the `next_page` cursor as `page`, and `next_page` is `null` when results run out. Exact fields vary by endpoint, so confirm them on the endpoint's reference page.